**All ports or named ports: what each Claude Tag entry type can express**

Refusing requests on all ports at once is possible in a Claude Tag Bundle, but permitting them requires naming the numbers. Any value from 1 through 65,535 can be named. In the beta Claude Tag API, which serves Claude Enterprise organizations only, the setting is `ports` inside a domain entry's `match`. Only an entry that blocks may set it to `null` for every port. An entry that allows always carries a list:

```json
{"match": {"hosts": ["example.com"], "ports": [443]}, "action": {"type": "allow"}}
```